**Which ID goes first in a version call?**

The positional argument depends on whether a Python call covers many versions or one. Browsing the history of a Claude Managed Agents memory store (beta) starts from the store, so `store.id` comes first. Acting on a single snapshot starts from that snapshot, so `version_id` comes first and the store moves to `memory_store_id=`. The first shape belongs to `memory_versions.list`, and the second to `memory_versions.retrieve` and `memory_versions.redact`.

```python
versions = client.beta.memory_stores.memory_versions.list(
    store.id,
    memory_id=mem.id,
)
version = client.beta.memory_stores.memory_versions.retrieve(
    versions.data[1].id,
    memory_store_id=store.id,
)
```